A weather alert service rewrites official bulletins in plain language, and storms make its traffic arrive in bursts. Its developer wants a local pacing layer in front of the Claude API, and a code reviewer has left one comment on the pull request: which method does the server use to decide when there is too much traffic?

The answer is the token bucket algorithm. That is the algorithm used for rate limiting on the Claude API, where rate limits are the maximum requests per minute (RPM) and tokens per minute (TPM) set by an organization's usage tier.

With the name in hand, the developer can design the pacing layer around the real mechanism instead of a guess. The Rate limits documentation at `https://platform.claude.com/docs/en/api/rate-limits` covers the token bucket algorithm, limits, and tiers in detail. The organization's own rate limits are shown at `https://platform.claude.com/spending/rate-limits`.